**I assumed I could ask for "page 3" of our organization's invites. What page-number parameter does the Claude API use here?**

The List Invites endpoint (`GET /v1/organizations/invites`) pages with cursors rather than page numbers. A cursor is the ID of an object in the list that marks your position. Pass that ID as `after_id` and you get the page of results immediately after that object. Pass it as `before_id` and you get the page immediately before it.

```bash
curl "https://api.anthropic.com/v1/organizations/invites?after_id=invite_015gWxCN9Hfg2QhZwTK7Mdeu" \
    -H 'anthropic-version: 2026-10-21' \
    -H "Authorization: Bearer $ANTHROPIC_API_KEY"
```

This request returns the invites that come right after `invite_015gWxCN9Hfg2QhZwTK7Mdeu`. Both `after_id` and `before_id` are optional strings, so the first request of a run needs neither one.